**Q: We keep all our contracts in a contract management system. If I connect it to Anthropic's Commercial Counsel plugin, what do I actually get from that?**

Three things, according to the README of the Commercial Counsel plugin in the claude-for-legal repository. Once a contract lifecycle management (CLM) system is connected, the plugin's reviews check for prior agreements with the same counterparty. It can also bulk-load the renewal register, which is the plugin's list of cancel-by deadlines. And it can create records with review memos attached. Ironclad is the contract lifecycle management connector that ships configured in the plugin's `.mcp.json` file. All three capabilities are conditional on having the CLM connected.